A static or long-lived API key cannot be used with Anthropic's first-party API and Console by a customer that holds Specialized Access in the Cyber Verification Program. The ban reaches interactive use too, such as working in Claude Code, Claude Console, Claude for Enterprise, or another Anthropic application surface. The general principle holds on every deployment platform the customer uses to access the model: Approved Users and workloads alike authenticate with short-lived credentials that the platform's native identity service issues and manages. This requirement is Credential Management.